# Post-Incident Review: A Go Job Queue That Altered and Ignored Request Data

**Context.** A team's worker read Claude API requests from a database as JSON and sent them with the Anthropic Go SDK. Three defects surfaced in turn.

**Defect 1: values vanished with no error.** The worker unmarshaled each row into `anthropic.MessageNewParams` and sent the struct. Types with `Param` in their names are built for outgoing requests only and don't fully support round-trip deserialization. A decode followed by an encode can silently discard keys that the struct doesn't define, unknown variants of most unions, and explicit nulls on fields that aren't a `param.Opt[T]`. The fix added a second call, which requires SDK v1.20.0 or later:

```go
var params anthropic.MessageNewParams
if err := params.UnmarshalJSON(row); err != nil {
	panic(err)
}
param.SetJSON(row, &params)
```

`UnmarshalJSON` makes the fields readable, and `param.SetJSON` attaches the original bytes.

**Defect 2: an edit had no effect.** A later change assigned `params.MaxTokens = 2048` after those calls, yet requests kept the stored number. This is the designed behavior. Once raw JSON is attached to `MessageNewParams`, the SDK sends it in place of the struct's body fields, including fields that you modify.

**Defect 3: the same recipe failed for single tools.** Another table held individual tool definitions, restored into `anthropic.ToolUnionParam` with both calls. That type is itself a union, as is `MessageParam`. When `UnmarshalJSON` fills one of a union's variants, the SDK sends the variant and not the raw JSON. The corrected code makes one call only:

```go
var tool anthropic.ToolUnionParam
param.SetJSON(toolRow, &tool)
```